**`BetaMCPTool` and `BetaMCPToolParam` (Claude Platform, beta Messages API)**

`BetaMCPTool` is the beta Messages API object that represents a tool as an MCP server lists it. Its `name` is a string giving the tool's name on that server. Its `input_schema`, of type `map[unknown]`, is the tool's input schema. A third field, `description`, is an optional string. The related type `BetaMCPToolParam` is documented with the same description: a tool as listed by an MCP server, with its name, description and input schema.

```
BetaMCPTool object
  input_schema: map[unknown]
  name: string
  description: optional string
```